**Cheat sheet wanted: PHP constraint arguments by who checks them**

*Writing onboarding notes for my team. We use structured outputs with the Claude PHP SDK. Can someone sort the `#[Constrained]` options for me?*

`#[Constrained]` is the attribute that adds constraints to a property of an output class, and its arguments fall into two groups.

| Group | Arguments | Treatment |
| --- | --- | --- |
| API-enforced | `description`, `format`, `const`, `itemClass`, `minItems` (0 or 1 only) | Sent in the schema |
| SDK-validated | `minimum`, `maximum`, `multipleOf`, `minLength`, `maxLength` | Removed from the sent schema |

The second group still has an effect. The SDK appends each of those constraints to the field's description and validates the response against it. For your notes, flag the limit on `minItems`: it counts as API-enforced with the values 0 and 1 only.